# How to add Claude Code to a dev container

A dev container is an isolated, Docker-based environment that a whole team can run identically. Claude Code gets into one through the Claude Code Dev Container Feature, which installs into any dev container and works with tools that support the Dev Containers spec, including VS Code, GitHub Codespaces and JetBrains IDEs. Opening the container in VS Code or Codespaces also brings in the Claude Code VS Code extension, a part that other editors ignore.

**1. Declare the feature.** Save this as `.devcontainer/devcontainer.json` in the repository:

```json
{
  "image": "mcr.microsoft.com/devcontainers/base:ubuntu",
  "features": {
    "ghcr.io/anthropics/devcontainer-features/claude-code:1.0": {}
  }
}
```

If the repository already has that file, copy in just the `features` block. Swap the `image` value for your project's base image, or delete the line when your existing file uses a Dockerfile.

**2. Rebuild.** In VS Code, bring up the Command Palette with `Cmd+Shift+P` on Mac or `Ctrl+Shift+P` on Windows and Linux, then run **Dev Containers: Rebuild Container**. GitHub Codespaces, the Dev Containers CLI and other IDEs each have a rebuild action of their own, so use that one instead.

**3. Sign in.** Once the rebuild finishes, open a terminal in the container, run `claude` and follow the authentication prompt. The prompt depends on your provider:

- With Anthropic, you sign in through a browser using your Claude account or your Anthropic Console account.
- With Amazon Bedrock, Google Cloud's Agent Platform or Microsoft Foundry, Claude Code relies on your cloud provider credentials.